Leo, a contractor who has joined a logistics company, tries to enter the options for a ticket-tracking plugin that he used at his previous client. Claude Code refuses to accept them. He retries from the shell, then from inside a session, and gets the same refusal.

Switching commands will not help if the company blocks that plugin. Claude Code 2.1.337, released on December 4, 2026, changed three commands to refuse options for a plugin that the user's organization blocks:

```
claude plugin configure
claude plugin install --config
/plugin install
```

The first two run from the shell, and the third is typed inside a Claude Code session. All three respect the same block, so Leo's refusal points to the organization's decision about the plugin rather than to a typo in the options he entered.